A counterfeit seller of a fitness company's water bottles lists them on a marketplace, runs its own web store and supplies a few gyms. The company's counsel debates whether to report the listing or send a letter.

The cease-desist skill in Anthropic's ip-legal plugin (claude-for-legal repository) says the two paths are not mutually exclusive and recommends filing both when conduct is marketplace-based. According to the skill, a marketplace takedown often resolves in days, while a cease-and-desist (C&D) letter gives the infringer time to sell through inventory while negotiating. The C&D covers off-platform conduct that the platform report cannot reach: a DTC site, wholesale, social and physical retail. Here that means the web store and gym sales. The pre-send brief notes whether the parallel takedown has been filed, is queued, or is declined, and why.